Which endpoint fetches the content or metadata of a file from a Claude Enterprise chat? The answer depends on where the Claude Compliance API handed you the ID, for instance the `files` array versus the `generated_files` array of a message. The opening characters of the ID don't answer it, so IDs are best treated as opaque strings. A single exception exists: deleting files that Claude gave a user, where the ID prefix does matter.